The workspace reported for a newly created agent memory document is not always the workspace where its memory store was created; the two may differ if the store is account-scoped. The Claude Compliance API reports the workspace the request was scoped to, and a request made with organization-scoped credentials shows the organization's default workspace. That value, an ID like "wrkspc_01HX...", is the optional `workspace_id` field of the `platform_memory_created` activity in `GET /v1/compliance/activities`.